The manager of a small print shop has been asked by an employee to approve a Claude add-on for making geometric patterns. She has never heard of the company behind it and wants to know whether anyone has confirmed who they are.

The add-on is Image Generator, a plugin made by MegaScenes, and its entry in the Claude plugin marketplace shows its developer tier as Verified. The marketplace explains the label this way: "Verified plugins come from developers whose identity Anthropic has verified." For the manager, this means Anthropic has verified the identity of the developer, MegaScenes, which is the point she was unsure about. The label as worded concerns who the developer is. She can check it herself on the Image Generator listing, where the "Developer tier" line reads Verified and the "Made by" line names MegaScenes.